A hiking-route companion on Claude Haiku 4.5 chats with walkers across multi-week treks through the Messages API. The developer is tired of maintaining a script that squashes old trail notes and wants the platform to take over.

Threshold compaction (beta) is the built-in answer, but the `compact_20260112` edit doesn't list Claude Haiku 4.5 on any platform. That model gets compaction only in Managed Agents, where it is always on.

There are two routes. Keep Claude Haiku 4.5 and run the companion on Managed Agents, or stay on the Messages API and move to Claude Haiku 5.5, the Haiku model listed for threshold compaction there. In Python, the second route looks like this:

```python
response = client.beta.messages.create(
    betas=["compact-2026-01-12"],
    model="claude-haiku-5-5",
    max_tokens=16000,
    messages=messages,
    context_management={"edits": [{"type": "compact_20260112"}]},
)
```

With no `trigger` given, summarization starts at 150,000 input tokens.